**Q: What columns do the patent and civil tables have in `/claim-chart`?**

The `/claim-chart` skill in Anthropic's claude-for-legal Litigation Counsel plugin gives an example markdown table for each mode, and both have seven columns. The patent-mode header is:

```markdown
| [#] | Element (verbatim) | Accused feature | Evidence (pin-cited) | Mapping | State | Verified |
```

The civil-mode header is:

```markdown
| [#] | Element | Evidence supporting (pin-cited) | Evidence contradicting | Strength | State | Verified |
```

Both begin with a row number and the element, and both end with State and Verified. In between, the patent example records the accused feature, the evidence and the mapping. The civil example splits evidence into supporting and contradicting columns and adds a strength rating. "Pin-cited" means that each item points to an exact location, such as a page or deposition line.